**Q: Our team splits its calls between Teams and Google Meet. I assumed the Read AI connection for Claude only handles Zoom. Is that right?**

No, it covers more than Zoom. Read AI, an AI meeting notetaker listed in the Claude marketplace, names Zoom, Microsoft Teams and Google Meet in its listing, along with video conference platforms more generally. After you connect Read AI to Claude, you can search, retrieve and work with meetings from those platforms. The listing also says there is "no copy-paste required", so you don't have to move a transcript from your Teams call or your Google Meet call into the chat by hand before asking Claude about it.